Signups at a language-learning startup went from 800 last week to 900 this week, and the growth marketer wants to know how the dashboard tile will word that and how she can style rises differently from drops. The `renderKPI` function in the `/build-dashboard` skill, part of the data plugin in Anthropic's knowledge-work-plugins repository, writes the period-over-period change like this:

```javascript
const sign = pctChange >= 0 ? '+' : '';
changeEl.textContent = `${sign}${pctChange.toFixed(1)}% vs prior period`;
changeEl.className = `kpi-change ${pctChange >= 0 ? 'positive' : 'negative'}`;
```

Here `pctChange` is the percentage change and `changeEl` is the element that shows it. Her tile reads "+12.5% vs prior period": one decimal place, with a `+` whenever the change is zero or greater. The element gets the class `kpi-change positive` at zero or above and `kpi-change negative` below zero, which gives her CSS a hook for each case.